**We'd be happy just staying on the fallback model. Will the SDK thread helper move over on its own, or do we have to do something?**

You have to make the move. With message threads (beta) and server-side fallback on the Claude API, the API stores no turn written by a fallback model. For as long as fallback answers keep coming, the helper sends the full conversation in a new create request each turn, and it resumes continue requests only after a response from the model you requested.

To settle on the fallback model, start a new thread from the helper's params (`thread.params` in Python). Set `model` to the one named in the `fallback_message` entry of `usage.iterations`, omit `fallbacks`, and keep the `server-side-fallback-2026-07-01` header. Use parameters that model accepts, because values copied from your first request might be rejected.